# A map of the Connectors API: connectors, requests and blocks

The Connectors API, part of the Admin API, describes three kinds of things in a Claude Enterprise organization. It is in beta, requires `anthropic-beta: ce-connectors-2026-09-16` on every request, and is unavailable with HIPAA readiness enabled. All paths below begin with `/v1/organizations`.

| Question | Endpoint |
| --- | --- |
| Which connectors do we have? | `GET /connectors`, `GET /connectors/{connector_id}` |
| What does each custom role allow on one? | `GET /connectors/{connector_id}/rbac_roles` |
| What have current members asked for? | `GET /connector_requests`, `GET /connector_requests/{directory_connector_id}` |
| Who asked? | `GET /connector_requests/{directory_connector_id}/requesters` |
| What is blocked from requests? | `GET /connector_request_blocks`, `GET /connector_request_blocks/{directory_connector_id}` |

**Connectors** include those added by Anthropic. Each shows its on or off state, the tools it restricts, and who added it.

**Requests** are grouped by connector. An entry reports who decided and one of three statuses: `pending`, `approved` or `denied`. The requesters endpoint is finer grained, with an entry for every time a current member asked.

**Blocks** identify connectors the organization has blocked from requests. These endpoints matter because the Activity Feed, the Compliance API's event record, does not label block changes. In its `admin_connector_request_resolved` activity, a newly set block reads as `decision` `dismissed`, and a block removed on its own reads as `approved` with `resolved_count` equal to `0`.

The two path parameters come from different fields. Fill `{connector_id}` with a connector's `id`. Fill `{directory_connector_id}` with the `directory_connector.id` found on a request or block. Members named in any entry come with a user ID, a name and an email address.